# When the Activity Feed stays quiet about plugins and connectors

The Activity Feed is the Compliance API's record of events in a Claude Enterprise organization. An expected entry can be absent for several ordinary reasons, and knowing them saves a search for a bug that doesn't exist.

**Reads almost never appear.** Calls that read from the Connectors API (an Admin API beta for Claude Enterprise, unavailable with HIPAA readiness enabled) record no activity. Among Plugins API reads, exactly one can be recorded: downloading a plugin's files from a member's personal marketplace, logged as `claude_plugin_archive_accessed`. Listing plugins or retrieving a marketplace leaves nothing.

**Writes that change nothing are not logged.** Approving or denying a connector request, and setting or removing a block, take an Enterprise Admin API key with the write scope for connector requests. A Compliance Access Key can't perform them. An effective write is recorded in the key's organization, with the key shown as an `api_actor`, so look there. A write with no effect produces no entry.

**An owner's approval shows up under another name.** Connector requests generate three activities:

- `admin_request_created`, when a member asks in claude.ai (`request_type` is `enable_connector`)
- `admin_connector_request_resolved`, when a key approves, or when a key or an owner denies
- `mcp_server_created`, when a key's approval adds the connector or an owner adds it in claude.ai

An owner approves by adding the connector, which normally records `mcp_server_created` alone. A filter on `admin_connector_request_resolved` will therefore usually show no trace of that approval.

**The key may not be able to read the feed.** The scope `read:compliance_org_data` lets a Compliance Access Key read plugins and connectors while the Compliance API is on. Feed access is separate and needs `read:compliance_activities` or `read:org_audit`.